# Comparison: kubectl and Helm in the Kubernetes MCP Server

The Kubernetes MCP Server, a plugin in Claude's marketplace for managing Kubernetes clusters, involves two external programs: kubectl and Helm. They differ in whether they are required and in how many of the server's tools are named for them.

| | kubectl | Helm |
|---|---|---|
| Status | Required | Optional |
| Version named in the listing | None | v3 |
| Location | Installed and in the PATH | Installed and in the PATH |
| Tools named for it | Eleven | Three |

**Prerequisites.** Three things are mandatory. Besides kubectl itself, the user needs a valid kubeconfig file with contexts configured and access to a Kubernetes cluster set up for kubectl, such as minikube, Rancher Desktop or GKE. Helm v3 is the fourth item and is marked optional.

**The kubectl family.** Six tools cover get, describe, create, apply, delete and logs operations. The remaining five are `kubectl_patch`, `kubectl_rollout`, `kubectl_scale`, `kubectl_context` and `kubectl_generic`.

**The Helm family.** All three Helm tools end in `_helm_chart`. They are `install_helm_chart`, `upgrade_helm_chart` and `uninstall_helm_chart`.

**Tools in neither family.** Eight further tools complete the list of 22. Port forwarding appears as a pair, `port_forward` and `stop_port_forward`. The other six are `exec_in_pod`, `node_management`, `list_api_resources`, `explain_resource`, `cleanup` and `ping`.